**`ListPromptsResult` fields in MCP 2026-07-28**

`ListPromptsResult` is the result object that a server returns for a `prompts/list` request in version 2026-07-28 of the Model Context Protocol (MCP) specification. Four fields are required: the string `resultType`, the number `ttlMs`, `cacheScope` with the value `"public"` or `"private"`, and `prompts`, an array of `Prompt` objects. Two fields are optional: `_meta`, a `ResultMetaObject`, and the string `nextCursor`. The type also permits additional keys.

```ts
interface ListPromptsResult {
  _meta?: ResultMetaObject;
  resultType: string;
  nextCursor?: string;
  ttlMs: number;
  cacheScope: "public" | "private";
  prompts: Prompt[];
  [key: string]: unknown;
}
```